**When a vault credential gets checked**

A vault credential in Claude Managed Agents (beta) is saved exactly as you supply it, and validation waits until session runtime. A vault is the store that holds secrets for sessions. Successful creation therefore says nothing about whether the secret works. An invalid credential shows up during the session as an authentication error or a downstream error. That error is emitted, and it does not block the session from continuing.